**Anything before and after Claude: a comparison**

Anything is a startup whose AI agent builds software for non-technical users. Anthropic's case study on the company contrasts its earlier stack with the one built on Claude and the Claude Agent SDK, a collection of tools for building agents on top of Claude Code.

| Area | Before Claude | With Claude |
|---|---|---|
| Reliability | The models were prone to outages. | Co-founder Marcus Lowe cited reliability at scale as important. |
| Team's attention | The team built multi-stage pipelines that called separate agents for code and spliced it in manually. It relied on RAG (retrieval-augmented generation) pipelines to locate relevant code and package documentation. | Lowe said the team could focus "more on building the agent and solving the full user job rather than just making the AI function." |
| What could be built | Single-page applications were achievable. A production-quality product with databases, integrations and mobile deployment was a different problem entirely. | Users could build full-stack, multi-platform applications with backends, mobile apps, API and AI integrations, and product paywalls. |

Lowe described "a baseline level of quality needed to move from simple or single-page applications to multi-page, full-stack apps," and said Claude helped Anything reach it.

The integration itself was short. Working with the Agent SDK, the team had Claude integrated in a day. Anything typically budgets weeks of testing and iteration for a new model, but Claude Opus 4.6 performed strongly enough from the start that those weeks were not needed.

As for volume, the case study reported that users had built more than 800,000 apps in the preceding five months, and that many of those users had never written code.